**Web Fetch domain check and `skipWebFetchPreflight`**

The Web Fetch domain check runs in Code sessions of Claude Desktop on third-party (3P). Before Claude Code fetches a page, it sends that page's hostname to `api.anthropic.com`. Managed configuration offers two ways to turn the check off: set `skipWebFetchPreflight` to `true`, or add `WebFetch` to `disabledBuiltinTools`. The check is active by default, and either change is enough to stop it.